Paint-store staff ask Claude to total the litres for two rooms. The addition tool was first written in Go, and the developer recreating it in C# types `input.A` from habit, then finds there is no such variable.

How arguments arrive under the beta tool runner, which calls your code when Claude uses a tool, differs between Anthropic's SDKs. A Go handler receives its own input struct, already filled in, so it reads `input.A`. A Java function receives a parsed instance of its input class. In the documented C# pattern, the `Run` delegate of a `BetaRunnableTool` gets `toolUse` and fetches each value from `toolUse.Input` by key, converting it on the spot:

```csharp
Run = (toolUse, _) =>
{
    var a = toolUse.Input["a"].GetDouble();
    var b = toolUse.Input["b"].GetDouble();
    return Task.FromResult<BetaToolResultBlockParamContent>($"{a + b}");
},
```

The keys `"a"` and `"b"` are the property names from that tool's schema.